**The MakeBox desktop theme plugin for Claude Code shows "Verified." That refers to the developer's identity being confirmed, correct? And who built it?**

Correct. Verified is the developer tier shown for Modify Your Claude Code Desktop by MakeBox in the Claude marketplace, and the marketplace defines it this way: "Verified plugins come from developers whose identity Anthropic has verified." The label is therefore a statement about who the developer is. In this case the maker is MakeBox AI. If you are looking for the plugin by category, it is filed under Claude settings; it customizes how Claude Code looks in the Claude desktop app.